The company's email domain matters twice when a Claude customer applies through a vendor's link in Anthropic's Verification Portal for zero data retention or Enterprise Frontier Safeguards (in beta). The sign-in must use a work address on that domain, and so must the security contact, who needs to be reachable 24/7. Permissions matter as well. Individual accounts are excluded, and the applicant needs one particular role in the Claude API organization and in each organization already linked to it in the portal: Organization Admin.